Aisha is building a history screen for a game studio's lore notes. It shows the saved revisions of each note, and she wants a "current" badge on the right one. She searches the revision data for something like an is-latest marker and finds none.

In the Claude API's memory stores (beta), a memory is a text document, and memory versions have no flag that marks the latest one. The pointer lives on the memory object instead. Its `memory_version_id` field, a value starting with `memver_`, is the ID of the memory version that holds the memory's current content. Aisha compares each version's ID with that field:

```python
is_current = version_id == memory["memory_version_id"]
```

In this line, `memory` is the parsed memory object and `version_id` is the ID of the version being drawn. The matching version receives the badge.